**Worked example: the Friday forecast skill in Claude Cowork**

Travis Bryant, Head of US Mid-Market GTM at Anthropic, owes Anthropic's sales leadership a forecast rollup each week. He produces it with a scheduled skill in Claude Cowork and says it saves him about three hours per week.

**Inputs.** The skill draws on three kinds of material:
- opportunity records and submitted commits from Salesforce's Forecast tab
- token spend from BigQuery
- notes from a handful of internal documents

**Output.** These become a single-page web report laid out exactly as leadership wants to read it. The page holds top-line metrics, top deals, movers and decliners, and a forecast snapshot rolled up from each first-line manager.

**Delivery.** Ahead of Monday's forecast call, the skill deploys the page to an internally shared link.

**The human part.** On Monday Bryant supplies the commentary, which he sums up as "Claude builds the what; I do the why."

The example illustrates his first recommendation to sales teams, which is to put prep on a schedule and encode the team's required format into the skill. With the layout built in, his Monday time is spent on commentary, not formatting. Teams that want a base to build on can use Anthropic's Sales plugin, whose baseline skills include call prep and, Bryant says, are meant to be customized to how a team actually works.

A web page is one of the formats Bryant cites when he explains why Claude Cowork stuck for him. Outputs land in docs, web pages and Salesforce updates, prompts read like English sentences, and the built-in human-in-the-loop pattern has Claude propose and Bryant approve before anything ships.